Long conversations change how adaptive thinking behaves on Claude Platform. In this mode Claude determines afresh for each request whether to think, and the amount per request tends to drop as the conversation grows. For a hard turn that arrives late, steer from the prompt. Ending that user message with `Please think hard before responding.` affects the one turn and leaves the cached prompt as it is.